Crop-imagery orders in a satellite analytics dashboard complete through a callback that can fire at any moment. Sometimes it fires while the app is still waiting for Claude's response to another request, and the handler immediately writes the image summary into the conversation.

With async tools on the Messages API, the order was first answered with a `tool_result` carrying `status: "running"`, and the summary is a late result: another `tool_result` with the same `tool_use_id`. A result that becomes ready while a request is in flight has to be held. It goes in the message that follows the response to that request, which also keeps a response from Claude between any two results for the call.

In practice, the callback stores the summary in a queue, and the loop empties the queue when it builds its next `user` message. The API doesn't track running calls, so this bookkeeping belongs to the application.